Priya runs engineering at a small logistics company and wants Claude to work with the firm's shipment-tracking system. She has heard that this takes a server of a particular kind, but nobody on her team has designed one, and she wonders whether Anthropic offers guided help.

Anthropic does, in the form of the `mcp-server-dev` plugin. It lives in the `plugins` folder of the `anthropics/claude-plugins-official` repository on GitHub, the folder that holds plugins developed and maintained by Anthropic itself. Its stated purpose is to supply "Skills for designing and building MCP servers that work seamlessly with Claude." That covers both halves of Priya's problem: deciding how the server should be designed, and then building it. Her team can begin by asking Claude to "help me build an MCP server", which triggers the plugin's entry skill, `build-mcp-server`.